**An approval prompt in a mode that rarely asks**

A front-end developer on macOS works in a Code session in Claude Desktop with Bypass permissions mode selected. After an update, the session stops to ask before starting the dev server defined in `launch.json`, and he suspects that his mode was reset. His employer runs a third-party (3P) deployment on its own provider setup.

The prompt is intended. For 3P deployments, Claude Desktop v4.4212.0 (2026-10-29) changed Code sessions to ask for approval before starting a dev server from `launch.json` in Auto and Bypass permissions modes. The change applied where shell commands are limited, either by Claude Code's sandbox or by deny or ask rules in managed settings. The sandbox is the default on macOS, Linux and WSL, which accounts for the prompt on his Mac. He approves the request to start the server.